**Q: I take the last item in `usage.iterations` as my context size. After compaction it showed a few thousand tokens for a huge conversation. Why?**

You read a `compaction` entry. In the beta Messages API, it reports only the tokens of the compaction operation, the server-side request that summarizes the context being closed. Closing a ~200k-token context can show just a few thousand tokens, and they aren't included in the top-level `usage` fields.

Calculate context window size from the last `message` entry, and never from a `compaction` entry, even when it comes last.

With an input-token trigger (the default, 150,000 tokens unless configured otherwise), each `compaction` entry closes a context that reached at least that threshold, possibly exceeding it by the final iteration's output and tool results.